**The `echo` route in the reference MCP tunnel config**

`echo` is the example route in `config/mcp-proxy.yaml` for MCP tunnels on Claude Platform (research preview), written as `echo: http://hello-mcp:9000`. It targets the Python sample MCP server, which runs once this service is appended to `docker-compose.yaml`:

```yaml
  hello-mcp:
    image: python:3.13-slim
    working_dir: /app
    volumes:
      - ./hello_server.py:/app/hello_server.py:ro
    command: sh -c "pip install --quiet mcp && python hello_server.py"
    restart: unless-stopped
```

To reach your own MCP servers, replace `echo` or add further routes beside it.